**Our infrastructure team creates every bucket in their own AWS account, not the one I signed up with. What do I tell them, and when is the bucket usable?**

Tell them their account works. When you connect customer-owned storage (your own bucket) for Enterprise Frontier Safeguards, which is in beta, on Claude Platform on AWS, the Claude Console's **Connect storage** dialog prefills **AWS account ID** with the account where you signed up. That value is editable. Replace it with your infrastructure team's account ID to create the bucket there.

Creating the bucket isn't the finish line, though. Workspaces can use it only once **Test setup** passes, so get a passing result before you move on to selecting the bucket for a workspace.